`view=full` on the Claude API's beta memory list endpoints returns each object with its `content` populated, and it also caps `limit` at 20. A list operation that includes content therefore returns at most 20 items per page. List operations default to `view=basic`, which sets `content` to `null`, so the full view and its cap come into effect when the request asks for them.